A client that has stored no position yet can subscribe or poll for MCP events without sending one, and an emit-only server that has no replay history can skip the field in everything it sends. Neither breaks conformance, and the receiving side MUST NOT fail over the omission. SEP-3415 (created 2026-10-05, status Final), the Model Context Protocol's Events extension, makes this work by requiring that a missing `cursor` in a request, response or delivered payload be treated identically to `cursor: null`.